**Q: Which Claude Code messages mean the trouble is my connection? I keep seeing "Can't reach the API server" with a code after it.**

That one is a network error. Claude Code classifies these messages as network errors:

- `Unable to connect to API`
- `Unable to connect to API (INVALID_PURPOSE)`, or `INVALID_PURPOSE` during setup or `/login`
- `Connection refused —`
- `Can't reach the API server —`
- `No internet route —`
- `Couldn't connect through your proxy`
- `Connection dropped`

The last five each appear with an error code in parentheses, which explains the code you are seeing. Take note of `INVALID_PURPOSE`: even when it shows up during `/login`, it belongs to the network group, so use network troubleshooting for it.